A systems administrator at a logistics company tightened Claude's Microsoft 365 permissions a week after the laptops had updated. A dispatcher's recurring job still moves SharePoint files without asking anyone, and the administrator suspects the setting never arrived.

Timing explains it. Claude Desktop 20.12914.0 or later lets users of the local Microsoft 365 connector choose **Allow for all tasks** for a write tool such as `sharepoint_move_item`. He set only `mcpWriteToolsAlwaysAllowEnabled` to `false`, the key that limits an approval to one task or Code session, and he set it after devices updated. In that case, scheduled tasks in the Claude tab still use each **Allow for all tasks** that a user already gave.

To have Claude ask before every call in every mode, he can set the tool to `"ask"` in the connector entry's `toolPolicy`.